**Brand-new OAuth app, first customer approval went fine, then `unauthorized_client` when trading the code. Did I skip a setup step?**

Probably. With Claude Platform OAuth linked billing (beta), open the app's setup in the Claude Console and confirm three things:

1. An operator service account is chosen for the app.
2. The app has a default workspace, and it isn't archived.
3. The operator service account is a member of that workspace. If it isn't, choose a workspace it belongs to, such as the built-in one named **Default**.

Once the gap is fixed, submit the same authorization code again. This refusal doesn't consume the code, which lasts 5 minutes, so the customer needn't approve again while it's still valid.